**Refusal after a malformed strict tool call has no credit token. Expected?**

*Requesting a model newer than Claude 5.5 with server-side fallback (Claude API beta).*

Yes. With strict tool use or structured outputs, when the requested or a fallback model is later than Claude 5.5, a refusal that follows output not matching your schema can come back with no further fallback attempt, streamed or not.

What happens with the fallback credit token (the token for your own retry) depends on that output. After a tool call, there is no token. After JSON output, redeeming the token can fail with a 400 error.

For that 400, check whether a server tool ran. If none did, resend without the token. If one did, pass the error to your caller, since retrying runs and bills the tool again.